**Our team is on Perforce, not git. Can I still run parallel Claude Code sessions in separate working copies?**

Yes, with two hooks. Claude Code's worktree isolation, which gives each session its own copy of the files to edit, relies on git by default. For Perforce, SVN, Mercurial or any other version control system, you supply the logic yourself. A `WorktreeCreate` hook builds the separate working directory, and a `WorktreeRemove` hook cleans it up when the session ends. Set up both, so that creation and cleanup are each covered. With the hooks in place you start sessions the usual way, for example `claude --worktree feature-auth`.